At a marketing agency, Fatima oversees a third-party (3P) deployment of Claude Desktop. Staff would raise a model's effort level for one hard job, and that choice then stuck as their default for routine work. Her fix was a reminder note in the team chat.

Claude Desktop v2.110.0 (2026-09-15) added three controls for 3P deployments:

- `defaultModelEffort` sets the effort level the default model starts at.
- `maxEffort`, placed on an entry in the `inferenceModels` list, hides that model's higher effort levels and holds Code sessions to the cap.
- `alwaysStartWithDefaultModel` starts every new conversation or task on the default model and stops saving a person's model and effort changes as their default.

Fatima can use `alwaysStartWithDefaultModel` to stop one-off choices from sticking, pick the starting level with `defaultModelEffort`, and add `maxEffort` to any model that needs a ceiling.